**Q: Orshot connector for Claude: what can it do with video, and can I check motion before rendering?**

Through the Orshot connector, Claude can render what Orshot's listing calls "true video" from a template. Individual elements in the design can have their own animations and transitions, described in the listing as per-element. Soundtracks come from your brand kit, the set of colors, fonts, images, videos and audio that Orshot keeps for your brand. You can also check the motion first: the connector offers free motion previews before you spend a render, so you can look at how the animations and transitions play before producing the final video.